`cma-server files audit` lists the files whose contents are gone after a database restore of self-hosted Claude Managed Agents. It applies when the restored deployment uses the Files API, and it belongs to the final checks and cleanup.

```bash
cma-server files audit
```

For how to run it, follow the documentation in the new release's archive. In a rollback, the new release is the one that you are leaving.